**Euromonitor Passport in Claude: an overview**

Euromonitor Passport is a connector listed among the plugins in the Claude marketplace. Its purpose is to bring the global market intelligence of Euromonitor International into Claude, so that a person working in Claude can put market questions to Passport directly. The listing's tagline is "Global market intelligence from Euromonitor Passport."

Five groups of professionals make up the intended audience: people who work in insights, strategy, research, marketing, and consulting.

A user asks a market question in natural language, meaning ordinary written sentences, and the connector answers in natural language. Three features of those answers define the product:

1. **Proprietary data.** Answers are grounded in Passport's own data.
2. **Expert analysis.** Answers also draw on the analysis that Passport holds.
3. **Traceable citations.** A traceable citation is a reference that leads back to the Passport material behind an answer. The citations let a user verify each insight where it originated.

The connector provides two tools in Claude. Their exact names are:

- `passport_ai_suggested_questions`
- `passport_ai_summary`

Both names begin with the prefix `passport_ai_`, and these two are the only tools that the marketplace listing for Euromonitor Passport shows.